A treasury accountant switched his organization's costing method from FIFO to LIFO this morning. The gains he sees look the same as yesterday, and he suspects the change failed.

One more step is needed. According to the tres-cost-basis skill in the TRES Finance plugin for Claude Code, cost basis has to be recalculated for configuration changes to take effect. That holds for four kinds of change: the strategy, a reevaluation (an adjustment to the fair market value of lots), spec-ID rules (which name the lot to dispose of), and fiat edits.

For this reason the skill tells Claude to remind the user about recalculation after any such change. Triggering the calculation is itself a mutation, so Claude is to check the current status and confirm with him before starting it.